The **tenant setup wizard** in Claude for Government is meant for tenant administrators who have just been given access to a new deployment and need to get it ready for the rest of their agency. It walks through five things that must be in place before everyone else can use Claude: a verified email domain, a connection to the agency's identity provider, at least one organization, seats for that organization, and a routing rule that places people in the organization.